`401` in the `status` field of a `request completed` line is normal for a Claude Enterprise MCP tunnel when it occurs before sign-in. The line is written by `mcp-proxy`, the tunnel stack's proxy, and `status` is the response from your MCP server. Sign-in here means the organization member clicking **Connect** on the connector in claude.ai. The condition matters: the test tool call made after signing in should show `200` or `202` instead.